Getting from an empty workflow file to a working Claude API call in GitHub Actions takes five pieces, in order. First, allow the job to request an identity token and read the repository, using `permissions` with `id-token: write` and `contents: read`. Second, place the Anthropic federation variables under the job's `env`. Third, pull the code with `actions/checkout@v5`. Fourth, save GitHub's OIDC token to the file named by `ANTHROPIC_IDENTITY_TOKEN_FILE`. Last, run the script, for instance `pip install anthropic` and then `python your_script.py`. This sequence is the GitHub Actions pattern for Workload Identity Federation (WIF).